`events.List(session.ID)`, where `events` is `client.Beta.Sessions.Events`, returns the event history of a Claude Managed Agents session (beta) in the C# SDK. Calling `Paginate()` on the awaited result gives the items.

```csharp
var events = client.Beta.Sessions.Events;
var history = (await events.List(session.ID)).Paginate();
```

Each item's `.Value` has the same types as the events that arrive on the live stream, such as `BetaManagedAgentsAgentMessageEvent` and `BetaManagedAgentsSessionStatusIdleEvent`.